# Code review: paging the activity summaries series

A teammate submitted this Bash script for the Claude API's beta Get Activity Summaries endpoint, which is open to Claude Enterprise organizations using a key with the `read:analytics` scope. The goal was a five-day preview, followed by more pages.

```bash
resp=$(curl -sG https://api.anthropic.com/v1/organizations/analytics/summaries \
    -H "Authorization: Bearer $ANTHROPIC_API_KEY" \
    -d 'starting_date=2026-01-01' \
    -d 'ending_date=2026-07-20' \
    -d 'limit=5')
cursor=$(echo "$resp" | jq -r '.next_page')
curl -sG https://api.anthropic.com/v1/organizations/analytics/summaries \
    -H "Authorization: Bearer $ANTHROPIC_API_KEY" \
    -d 'starting_date=2026-01-01' \
    -d 'ending_date=2026-07-20' \
    -d "page=$cursor"
```

**`limit=5` does not produce five rows.** The value is valid, since `limit` accepts 1 to 1000 and defaults to 100, but the parameter does not yet shorten this series. The first call returns all 200 days.

**The second call has no cursor to send.** The response has the same `data` and `next_page` fields as other analytics list endpoints, yet the series currently arrives complete in a single page and `next_page` is always null. Remove the call, or run it only when `next_page` is not null.

**Control the size with dates.** The endpoint returns one `BetaAnalyticsSingleDayActivitySummary` per day, counting `starting_date` and leaving out `ending_date`, sorted by ascending date. Five days therefore means a five-day range:

```bash
curl -sG https://api.anthropic.com/v1/organizations/analytics/summaries \
    -H "Authorization: Bearer $ANTHROPIC_API_KEY" \
    -d 'starting_date=2026-01-01' \
    -d 'ending_date=2026-01-06'
```

**The original range is allowed.** A range may span up to 366 days, so 200 days fits, and no response holds more than 366 entries.